**Our plant has a controlled NCR form and its own jargon. We say "traveler," for one. I'm assuming the plugin sticks to our form and our words?**

Yes. The ncr-writeup skill in Anthropic's Claude for Manufacturing plugin writes the nonconformance report (NCR) on the plant's or the customer's controlled template, never the house style. It reads the plant's vocabulary, sites, standards and template location from the `## Plant context` block, and the plant's NCR template is captured during `onboarding`, the setup that starts when you say "set us up". Your example is the one the skill itself uses: a plant that says "traveler" gets an NCR that says traveler.